`CLAUDE_ENV_FILE` is an environment variable holding the path of a file where a Claude Code hook can persist environment variables, and `Setup` hooks have access to it. Variables that a `Setup` hook writes there carry into subsequent Bash commands for the session, the same way they do for `SessionStart` hooks. Appending with `>>` keeps what other hooks wrote. A hook that runs in PowerShell doesn't get this variable.

```bash
#!/bin/bash

if [ -n "$CLAUDE_ENV_FILE" ]; then
  echo 'export NODE_ENV=production' >> "$CLAUDE_ENV_FILE"
fi

exit 0
```